A user who approves an Agent Skill served over MCP has approved that one skill, and nothing is implied about skills stored in its subdirectories. Before a host loads such an inner skill as a skill of its own, or lets its frontmatter take effect, it needs the user's new and explicit consent. After that, the inner skill is treated as an ordinary MCP-served skill, so its `allowed-tools` frontmatter field still passes through the approval gate. This per-skill consent rule for nested skills comes from SEP-2640 (MCP Skills Extension, created 2026-04-23).